**`syncClaudeAiSkills` in Claude Code**

`syncClaudeAiSkills` is a Boolean Claude Code setting for terminal sessions where you sign in with a claude.ai account. Set to `false`, it stops Claude Code from downloading the skills enabled for that account, and Claude Code can move the ones already downloaded to a `.trash/` folder. It is unset by default, so those sessions sync your skills. A value of `true` is the same as unset.

```json
{
  "syncClaudeAiSkills": false
}
```